The cold-start-interview skill of the employment-legal plugin, from Anthropic's claude-for-legal repository, reports every integration it checks in one of three states. ✓ means connected and tested. ⚪ means configured but not verified; it applies when there is no way to probe the connector, and it comes with a one-line how-to for confirming in MCP settings. ✗ means not found, and the report then names the manual alternative and explains how to connect. Someone who sets up a connector afterward re-runs the check:

```
/employment-legal:cold-start-interview --check-integrations
```